**Cowork monitoring as a HIPAA check**

Cowork monitoring sends events about Cowork activity to an organization's OpenTelemetry collector. For an organization that uses it, those events serve as one step in confirming the HIPAA configuration for Cowork (local mode), the Cowork sessions that run locally in Claude Desktop. After the Primary Owner applies the configuration, the administrator runs a Cowork task on one managed computer and examines what the collector received. The events should contain no prompt text, no model responses, and no tool inputs.